**Finding the chats inside a project**

Narrowing Claude chat metadata to a project works only when the request also names users through `user_ids[]`, because org-wide queries do not support a project filter. `GET /v1/compliance/apps/projects` supplies the project IDs. Any project with `is_coordinated` set to true contains no chats, and its ID contributes nothing. The remaining IDs go in `project_ids[]` on the Claude API compliance endpoint `GET /v1/compliance/apps/chats`.

```http
GET /v1/compliance/apps/projects
GET /v1/compliance/apps/chats?project_ids[]={project_id}&user_ids[]={user_id}
```